To trim costs, a catering company proposes letting old Slack messages go. The reasoning: Claude sits in the event-planning channels, the developer already exports its transcripts, and so a second copy of each discussion exists.

The copy is incomplete. A Claude Tag transcript from the Compliance API remote session endpoints, available to Claude Enterprise organizations, records a conversation with Claude: user prompts, assistant responses, and tool calls and results. Claude doesn't receive every Slack post, so a menu change posted in the channel may never show up in any transcript. Nor does a transcript include every message that Claude did receive.

If the planners need every post, the company has to keep its Slack history. The Claude Tag export remains the right record for what Claude was asked, what it answered, and which tools it called.